Each call should pick up whichever JWT is on disk at that moment, since rotation replaces the file's contents over time. The Python example for the Sign in with Claude beta on Claude Platform achieves this by evaluating one expression per call:

```python
Path(os.environ["CLIENT_ASSERTION_FILE"]).read_text().strip()
```

`Path` comes from `pathlib`, and `os.environ` supplies the file's location. The token returned is the client assertion, and the variable naming its path is `CLIENT_ASSERTION_FILE`.